A delivery manager at a logistics company, Tomás, is scheduling his team's work. One developer maintains a job that pulls call records on request, and another maintains a service that receives automatic notices when calls finish. He asks whether both face the same cutoff.

They do not. The Zoom Phone deprecation notes in the Zoom plugin, a partner-built Claude plugin in the anthropics/knowledge-work-plugins repository, give a timeline extracted from the docs with two separate dates. Full deprecation of the legacy Call Logs API (v1) is April 2026. Full deprecation of the legacy Call Log webhooks (v1), the event notices pushed to an application, is May 2026.

The API date comes a month earlier, so Tomás puts the record-pulling job first and the webhook service second. The same notes include API and webhook migration maps naming the replacements for each.